**Sending a PDF so answers point back to it**

An astronomy club volunteer, Lena, has a PDF about Earth and wants a small Python script that asks Claude questions about it on Google Cloud's Vertex AI. She also wants each answer to say which passage it relied on, so she can check facts before a public talk.

Claude's citations feature does this. Her document block for a PDF looks like this:

```python
{
    "type": "document",
    "source": {
        "type": "base64",
        "media_type": "application/pdf",
        "data": file_bytes,
    },
    "title": "earth.pdf",
    "citations": { "enabled": True }
}
```

The block's `type` is `document`. Its `source` has type `base64` and media type `application/pdf`, with the file's data in `file_bytes`. The `title` names the document in citations, and `"citations": { "enabled": True }` tells Claude to track where it finds information. The citations she gets back include the exact cited text and the start and end page numbers.